Restocking orders for a vending machine operator come from an agent on the Claude API. Code rejects any order that a manager hasn't approved and any depot missing from a fixed list. Even so, a note planted in a service ticket nudged the agent to use a different listed depot.

Tool output can't get past checks in the application's code, but it can change which approved step or listed value Claude uses, and when. Three practices lower that risk without removing it:

* Treat all tool output as untrusted, and keep it inside `tool_result` blocks.
* Have code say where third-party text came from, in the result that passes it on.
* Replace `<` with `&lt;` and `>` with `&gt;` in third-party text. Skip this for text that Claude must see exactly, such as source code that it edits.